**What does Ramp actually do, and why does it show up in discussions of AI coding tools?**

Ramp is a financial operations platform. Its spend management products let companies set merchant-level restrictions, run automated approval workflows and streamline expense processing. It comes up in AI coding discussions because Anthropic published a customer story on how Ramp uses Claude Code, an AI coding assistant that runs from the terminal. That story describes Ramp as known for an engineering-first approach and as having a reputation for development velocity, shipping new features almost every other day. In Anthropic's telling, Ramp applied the same mindset behind its customer products to its internal development practices when it took up Claude Code.